**Q: Our team writes in both Confluence and Notion. How does Claude work with each of them?**

Anthropic described both in its November 10, 2026 announcement on interactive connectors, which let a tool open inside Claude. With Atlassian's connector, you open a Confluence page beside the Claude chat, ask Claude to write and edit, and review its changes live on the page. With Notion's connector, you can ask Claude to create a Notion doc or database. You then build it as you chat, or edit it yourself, without leaving Claude. In tools like these you get the full editor, signed into your own account.